Article 33(1) of the DSA sets out a threshold of 45 million. Anthropic compares the average monthly active recipients of its online services in the European Union, calculated over a six-month period, against this figure. When Anthropic made the comparison for the period ending 31 October 2025, it found that its EU average was well below the Article 33(1) threshold.